# Self-check exercises: Claude API latency levers

**Exercise 1.** A nightly job on the Claude API writes long product descriptions, and only its completion time matters. An engineer halves the prompt. What should the team expect?

*Answer.* Mainly a lower cost. When the wait covers the whole task, writing the output usually takes most of the time, so a shorter prompt removes few seconds.

**Exercise 2.** With no stated priority, put these in test order: lowering effort, enabling streaming, reducing output tokens.

*Answer.* Streaming, then output tokens, then effort. The default order opens with request and display settings, which aim to leave capability unchanged. Loop and output changes, which alter what the model sees or writes, come second, and tradeoffs come third.

**Exercise 3.** Name the tradeoff levers and what they spend.

*Answer.* They are fast mode, effort, model choice, thinking off and limits on the longest task. They exchange dollars, capability or answers for seconds.

**Exercise 4.** After running the `prompt-audit` subcommand of the `claude-api` skill, one tool description has grown. Did the audit fail?

*Answer.* No. The subcommand targets instructions, skills and tool descriptions written for older models, and it can lengthen the description of an under-described tool. That possibility is the reason its diff is timed like any other change.

**Exercise 5.** A sales spreadsheet is pasted into every request. Suggest an alternative and its risk.

*Answer.* Code execution lets Claude query the file in a sandbox, so the rows no longer have to sit in the prompt. It can add a call or add tokens somewhere else, and an eval on the workload shows whether it is worth keeping.